An electronics repair chain lets an agent order spare parts around the clock. The developer's current safeguard is a phone alarm that reminds her to look at review results and halt the agent by hand if something seems wrong.

On self-hosted Claude Managed Agents, risk detection can pause agents automatically. She opens the **Risk detection** page in the console, clicks **More actions**, turns on **Auto-pause**, and confirms.

She should weigh what a pause does before confirming. It stops all of the agent's running sessions, blocks new sessions, and ends the sandboxes of all its sessions. Resuming the agent doesn't bring those sandboxes back. For the parts agent, a pause would halt every ordering session in progress, not only the flagged one. An administrator resumes the agent with **Resume** on its page, and the next check can pause it again.